`IZoomVideoSDKSession` is Level 2 of the singleton tree in the Zoom Video SDK for Windows, and the users beneath it are Level 3. The Zoom plugin's Windows guide obtains the session from the root `sdk` object, then asks the session for the local user and for the list of remote users:

```cpp
// Level 2: Session
IZoomVideoSDKSession* session = sdk->getSessionInfo();

// Level 3: Users
IZoomVideoSDKUser* myself = session->getMyself();
IVideoSDKVector<IZoomVideoSDKUser*>* remoteUsers = session->getRemoteUsers();
```